Editors at a community news site click a button to have Claude suggest headlines. The PHP plugin behind it shows "Something went wrong" for every failure, and the developer wants messages that say whether trying again is worthwhile.

The Claude API PHP SDK distinguishes failures through exception classes in `Anthropic\Core\Exceptions\*`:

| Failure | Class |
|---|---|
| 400 | `BadRequestException` |
| 401 | `AuthenticationException` |
| 403 | `PermissionDeniedException` |
| 404 | `NotFoundException` |
| 422 | `UnprocessableEntityException` |
| 429 | `RateLimitException` |
| >=500 | `InternalServerException` |
| network | `APIConnectionException` |

Its base classes are `APIStatusException` and `APIException`. The plugin can suggest another attempt for `RateLimitException`, `InternalServerException` and `APIConnectionException`, the retryable category. For `AuthenticationException` or `BadRequestException`, it can direct the editor to the site administrator, because those 4xx errors are not retryable.